**Is there an Anthropic course for scientists, and do I get a badge at the end?**

*I heard Anthropic has training aimed at researchers. How long does it take, and can I put a badge on my profile afterwards?*

The course you heard about is AI Fluency for Scientists, offered on Claude Academy and currently in beta. It is a structured program that teaches scientists to approach their work in an AI-fluent way. Plan on about 3 hours in total, spread across 40 lessons. A badge is not part of the offer: AI Fluency for Scientists (beta) has no completion badge, so finishing all 40 lessons won't give you one to display.